**Q: Claude is showing a card asking to use my saved login. What do I click?**

That card appears when Claude needs a saved login set to "Ask every time," the default mode in which you approve each sign-in. Start by checking the site and the username shown on it. To go ahead, select "Allow once" and then confirm it's you with your passkey.

There are two other choices on the card if you don't want Claude to use the stored login: "Enter manually" and "Deny." Saved logins, which let Claude sign in to websites for you in its browser, are a beta feature rolling out gradually on Pro, Max, and Ultra plans in the US.